**math-olympiad (Claude Code plugin)**

math-olympiad is a plugin for Claude Code, offered in Anthropic's `claude-plugins-official` marketplace. Its files live in the folder `plugins/math-olympiad` of the GitHub repository anthropics/claude-plugins-official, where `/plugins` holds internal plugins that Anthropic develops and maintains. The plugin's README describes it as a "Competition math solver with adversarial verification." It works on competition problems and subjects the resulting proofs to checks that try to break them.